"My first layer peels up on one corner, but only with the gray filament and only since I moved the machine to the garage." Messages like this defeat the help bot at a 3D printer shop. Its developer keeps adding alternate phrasings to a matching table, now thousands of rows long, and the bot still falls back to a stock reply.

Frequent complex, open-ended queries are a consideration that Anthropic gives for picking Claude over other LLMs (large language models) for support chat. Claude can handle a wide range of topics and inquiries without producing scripted responses. It also needs no extensive programming of the permutations of user utterances, meaning the many ways a customer might word the same request.

With a chatbot built on the Claude API, the developer can stop extending the phrasing table and let customers describe printing problems in their own words.